**We approved every permission the Microsoft 365 connector asked for, so Claude should be able to read our Teams meeting transcripts now, right? It still can't.**

Approving the permissions isn't enough. The Microsoft 365 connector for Claude does request `OnlineMeetings.Read` and `OnlineMeetingTranscript.Read.All`, but by default Microsoft doesn't let apps access Teams meeting transcripts, whatever permissions they've been granted.

A Teams admin has to change a setting. In the Teams admin center, go to **Meetings > Meeting settings** and turn on **Microsoft Graph access** under **Transcript API access**. Speaker attribution is a separate switch that is also off by default. To include it, select "Configure" and turn on **Include speaker attribution**.